**Halfway through a session I inject a two-page style guide as a system message, and it applies for the rest of the chat. Does it stay outside the cache because it arrived late?**

No. A mid-conversation system message in the Claude Messages API becomes part of the stable history once it is in the conversation. From the next turn on, it can be read from the prompt cache like any other turn. With explicit breakpoints, move `cache_control` to a block past the style guide. With the top-level automatic caching field, the breakpoint moves past it for you.

The exception is a turn-scoped message, one with the beta setting `clear_at: "next_user_message"`. It can't carry `cache_control`, and once cleared it is never part of a cache key. Leave `clear_at` unset on a lasting guide.